A research assistant product runs long agent jobs for consulting firms, each paying for its own Claude usage. Jobs that pass the one-hour mark begin to fail, and the developer also wonders whether constant renewal keeps a firm connected forever.

Two clocks apply in Linked billing, part of the Claude Platform OAuth beta. A customer's access token, the credential that bills that customer, lasts at most 1 hour. Before it expires, the developer sends the customer's refresh token to the token endpoint and receives a new pair of tokens.

The refresh token has its own limit: at most 1 year, counted from the code exchange performed when the customer was linked. Refreshing doesn't extend that date, however often it happens. The developer schedules a refresh within each access token's lifetime, and links each firm again before its refresh token expires.